A marina's berth-assignment assistant shows approval prompts on the office desktop, but the harbormaster is usually out on the dock with a separate web app. The developer began building a relay so that one program could tell the other about an approval.

The Python reference custom tool loop for Claude Managed Agents (beta) makes that relay unnecessary. It accepts the first processed confirmation for a call, whichever client sent it, including an earlier run of the same process. The web app sends the event below, and an allow ends the prompt still open on the desktop.

```python
client.beta.sessions.events.send(
    session.id,
    events=[{"type": "user.tool_confirmation", "tool_use_id": event.id, "result": "allow"}],
)
```

Here `event` is the paused tool call. The same openness carries a risk: a script able to use an API key, a Claude API access token or a self-hosted worker's cloud credentials can approve its own call, so keep those away from scripts.